The `handbook-updates` skill is part of Anthropic's employment-legal plugin, also called the Employment Counsel plugin, in the anthropics/claude-for-legal GitHub repository. It diffs a proposed change to an employee handbook against the current version, then flags ripple effects elsewhere in the handbook and impacts on state supplements, which modify handbook policies for particular states. Its description says to use it when a user says "update the handbook", "add this to the handbook" or "handbook change", or when the user has a policy ready for insertion.